Price separates current Claude models more than size limits do, since all share a 1M context window and 128K synchronous output. The lowest input / output rate per million tokens, from $0.10 / $0.50, is Claude Haiku 5.5. At $4 / $20 sits Claude Opus 5.6, and at $8 / $40 Claude Fable 5.2. Those last two keep adaptive thinking, where the model sets its own amount of thinking, always on; Haiku 5.5 is listed simply as adaptive. Claude API default effort is `high` for Fable 5.2 and `medium` for the other two. Reliable knowledge runs through Oct 2026 for Opus 5.6 and Jun 2026 for both others.